A documentation lead at a university IT department has inherited a large set of Markdown pages in a Redocly project. She wants automated checks on them, but she is unsure which ready-made settings to start from, how strict each check should be, and what to do about pages that need an exception.

Those decisions belong to the `recheck-config` skill in the Redocly plugin for Claude. It is used when creating or tuning the `recheck` block and the `recheck/*` presets in a project's `redocly.yaml` file. The skill covers choosing presets, setting severities from measured counts, adding exceptions, adopting a baseline and validating. Her question about strictness is answered with measured counts, which the skill uses to set severities. The same skill applies whether she is creating the `recheck` block for the first time or tuning an existing one.